**What order: resume or add the tool?**

*Response came back with `pause_turn`. I want to hand Claude a new tool before it continues. Which step goes first?*

Resume first. A paused `assistant` turn is one that ends in a server tool result, and directly after it the Claude Messages API does not accept `tool_addition` or `tool_removal` blocks, which change the tools available mid-conversation (a beta capability). The sequence is:

1. Resume the paused turn.
2. Send the `tool_addition` block in the next `system` message, placed under the normal rules, for example after a `user` turn.

Plain instructions don't have to wait. A mid-conversation `system` message containing `text` blocks is accepted right after the paused turn, so you can add written guidance at that position and save the tool change for later.